A meeting-notes startup writes a checklist for standing up a fresh environment on Amazon Bedrock. The draft has one step, "run Terraform", on the assumption that the project and the AWS roles will appear along with the agents.

The checklist needs earlier steps. With `platform = "bedrock"`, which selects Claude Managed Agents on Amazon Bedrock, the Anthropic Terraform provider creates neither IAM roles nor Amazon Bedrock projects, so those are set up outside it.

The provider's `workspace_id` argument names the Bedrock project on this platform. Its value is either `default` or an ID that starts with `proj_`, and leaving it out means `default`.

```hcl
provider "anthropic" {
  platform       = "bedrock"
  aws_region     = "us-east-1"
  aws_account_id = "123456789012"
  workspace_id   = "proj_01AbCdEf23GhIj"
}
```

The provider doesn't check that the project exists. With a mistyped ID, a run that reads or deletes a resource stops with `Cannot tell whether the resource exists`, so the team verifies the ID by hand.